**Q: I'm calling the Claude Tag API with cURL and only getting the first batch of results. How do I get the rest? Do I increment a page number?**

There's no number to increment. Lists in the Claude Tag API (beta, Claude Enterprise organizations only) use a cursor. While more pages remain, the JSON response includes one in `next_page`.

1. Copy the `next_page` value exactly as returned.
2. Send it as the `page` query parameter on your next request, leaving the other query parameters the same.
3. Repeat until a response contains `"next_page": null`, which means there is no cursor and the list is finished.

Treat the cursor as opaque. Don't parse it, modify it, or build one yourself.